**Q: My folder is called `Finance (2024)`. Surely I have to escape those parentheses with backslashes in a Claude Code permission rule?**

No escaping is needed. Claude Code permission rules take the form `Tool` or `Tool(content)`, and any parentheses inside the content are literal. This rule is valid exactly as written:

```text
Edit(./Finance (2024)/**)
```

What matters is the rule's outer shape. It has to end at its closing parenthesis, so a rule such as `Bash(ls) x`, with text trailing after it, gets skipped as a `Malformed Tool(content) rule`, and so does a rule that is missing one of its parentheses. When you fix a rule for that reason, leave the parentheses in the folder name untouched.